Hollis, who administers Claude Code for a data team, wrote a deny rule of the form `mcp__<server>__<tool>(param:value)` and then saw a call blocked although the value he wrote appeared nowhere in it. The call had passed a structured object for that parameter.

That is how Claude Code treats non-scalar inputs in deny and ask rules for an MCP tool's parameter. If Claude sets the parameter to an object, or to a list containing an object, the rule applies without checking the value written in it. A plain list works differently: when Claude sends a list of strings, numbers, or Booleans, the rule applies if any one element matches. A blocked value tucked among several harmless ones is therefore still caught. Parameter rules for MCP tools in settings files require Claude Code v2.1.352 or later.